Whichever file holds a project's pytest configuration, whether `pyproject.toml`, `tox.ini`, `setup.cfg` or `pytest.ini`, the early plugin for `anthropic` Python SDK 1.x tests is registered in the same manner. That plugin calls `httpx2.alias_httpx()` so that mocking tools which patch `httpx` see the SDK's `httpx2` requests. Overwriting the line of default options would discard whatever was already there, so the existing options stay and `-p tests._alias_httpx` is added alongside them in `addopts`.